Wordsmith's platform for in-house legal teams serves organizations ranging from major UK PLCs (public limited companies) to NASDAQ-listed companies, according to the Claude case study that Anthropic published about it. The case study also says the platform has passed stringent security reviews. One of those reviews was an evaluation by Anthropic's own legal team.